**Q: An endpoint of ours got slow, and I was about to spend days building a benchmark suite. Is there a quicker first step with Claude?**

Anthropic recommends one in its October 6, 2025 article "Optimize code performance quickly." Before setting up complex profiling environments or writing benchmark suites, paste short code snippets into Claude.ai, the web interface, to determine whether the performance issue is algorithmic, structural or configuration-related. The article claims that, unlike traditional profilers that only show where time is spent, Claude explains why code is slow and how to fix it. That initial analysis is meant to help you decide between a quick code change and a comprehensive architectural review.